A Python tutoring app resends its whole exchange with Claude Opus 5.6 on every turn and wants the earlier part reused, with the usage printed afterward. One top-level argument and one print call in the Anthropic Python SDK cover both needs:

```python
import anthropic

client = anthropic.Anthropic()

response = client.messages.create(
    model="claude-opus-5-6",
    max_tokens=1024,
    cache_control={"type": "ephemeral"},
    system="You are a patient algebra tutor.",
    messages=[
        {"role": "user", "content": "I am studying quadratic equations."},
        {"role": "assistant", "content": "Good. Which part should we practice?"},
        {"role": "user", "content": "Factoring, please."},
    ],
)
print(response.usage.model_dump_json())
```

The `cache_control` argument here enables automatic caching, available on every platform other than Amazon Bedrock (`bedrock-runtime`).